Solo practitioners run their own caseload and also write briefs, so setup of Anthropic's litigation-legal plugin gives them two interview paths in sequence. First come questions on caseload, client expectations, office management and contingency or retainer economics (S1–S3), and then the firm associate's Parts A–D. Reserves, ASC 450, board memos and settlement-authority ladders up to a general counsel do not suit such a practice, so the instruction to Claude is "Do NOT run the In-house path". This is the rule for the role `solo` in the cold-start-interview skill of anthropics/claude-for-legal.